A restaurant software startup has a long Markdown file of rules for formatting menus, and a developer wants Claude to pick it up whenever a customer asks for menu work. An Agent Skill fits: it is a folder containing a `SKILL.md` file that Claude reads when it becomes relevant. The existing file begins straight away with its rules, so it needs a header first.

That header is YAML frontmatter, and it requires two fields, `name` and `description`, each with its own validation rules.

```yaml
name: formatting-menus
description: Formats restaurant menus. Use when a user asks to lay out or edit a menu.
```

The `name` allows at most 64 characters, only lowercase letters, numbers and hyphens, with no XML tags or reserved words. The `description` must be non-empty, at most 1,024 characters and free of XML tags. Both fields are pre-loaded at startup.